**Session budget amounts are in cents**

A session budget in self-hosted Claude Managed Agents takes its amount in cents, so "500" means $5. Give one to every unattended session on 0.20.0. That release let turns that call sandbox tools or custom tools carry on beyond 500 model replies with no limit, so the reply count no longer stops those turns. The 500 in the reply count and a budget of "500" are unrelated numbers.